**What exactly does `httpx2.alias_httpx()` change?**

*Saw this line at the top of a teammate's app that uses the Anthropic Python SDK. Is it scoped to that file? Can I move it lower?*

It is process-wide, and it has to stay early. After the call, `import httpx` resolves to `httpx2` for the whole Python process, not only in the module that made the call.

The reason it's there: the SDK sends requests with `httpx2`, an API-compatible fork of `httpx`. Tracing and mocking tools that patch `httpx` itself don't see those requests by default, and the alias lets them.

Call it once at startup, before anything imports `httpx`:

```python
import httpx2

httpx2.alias_httpx()

# remaining imports come after this point
```

Moving it below an import that pulls in `httpx` breaks that ordering requirement.